After a signing-key change, must a homemade checker at a dog-grooming franchise revisit each old access record? It does not need to. A checkpoint in the Access Transparency transparency log (beta) is a signed commitment to the entire history. Verify one checkpoint signed by the new key, then verify a consistency proof leading to it from your saved checkpoint, and all earlier entries are covered as well. Preparation depends on how the checker trusts keys. One that pins the published fingerprints has to be given the new fingerprint and its switch date before that date arrives, and Anthropic announces planned rotations at least 30 days ahead. One that keeps the verifier key set locally fetches the set again on meeting a signature whose key hash it does not hold.